**Three Patent Questions Compared: Novelty, FTO and EoU Skills in the Patsnap IP Plugin**

Patsnap's IP plugin for Claude includes three skills that each set patents against something else. They differ in where they begin and in what they produce.

| Skill | Starting point | Purpose | What it does |
|---|---|---|---|
| ip-novelty-search | An invention or technical proposal | Checking whether it is new | Compares its features with the closest patents, verifies the decisive evidence, and reports novelty and inventive step separately |
| ip-fto-search | A confirmed product and its target countries | Freedom-to-operate (FTO) research | Screens candidate patents, lets the user choose which ones go into claim analysis, and builds claim charts |
| ip-eou-investigation | The user's own patents | Finding third-party products that may use them | Finds relevant patents, explains their key claim features, researches competing products, and maps the evidence into a comparison |

The starting point is the simplest way to tell the skills apart. A proposal whose newness is in question belongs with ip-novelty-search, which keeps its finding on novelty distinct from its finding on inventive step.

In ip-fto-search the fixed inputs are a product that has been confirmed and the countries that it targets. The skill also contains a decision for the user: after candidate patents are screened, the user picks which of them proceed to claim analysis.

With ip-eou-investigation the patents are the user's own and the products belong to third parties. Those products are described as ones that may use the patents, and the skill's work is to research them and lay out the evidence in a comparison.